"Plan First, Ship Faster: How CodeRabbit Built Agent Orchestration on Claude" is a webinar available on demand at claude.com. In it, David Loker, VP of AI at CodeRabbit, shows how the company's orchestration system works and what builders can learn from its architecture. That system is a layer built on Claude that turns vague requirements into structured, reviewable plans before coding agents begin to execute. Brittney Tong (Growth GTM at Anthropic) and Ethan Dixon (Applied AI at Anthropic) are also listed as featured speakers.